When a concert goes on sale, a seat-recommendation service gets bursts of traffic and a few Claude API calls fail with rate-limit or server errors. The developer starts sketching a loop that sleeps and tries again.

That loop already exists. The Anthropic SDKs automatically retry 429 responses (rate limited) and 5xx responses (server-side errors) with exponential backoff, meaning longer waits between successive attempts. The `max_retries` setting customizes this behavior, and its default is `max_retries=2`. A service that wants more attempts during on-sale spikes raises that number instead of writing its own wrapper.

One kind of 429 does not respond to retries. When the usage tier's monthly spend cap is reached, the response has no `retry-after` header and retries fail until access resumes. On the Messages API, `error.details.error_code` is then `enforced_spend_limit_reached`.